Research mode in Claude works with usage credits, the pay-as-you-go option on Pro, Max, and Ultra plans. Credits apply to Research once the plan's included limits have been exceeded. One caution concerns the rate of consumption: Research sessions may use tokens more quickly, because they involve multiple searches and comprehensive analysis.